Five questions about Claude Code Review each have their own place at claude.ai/analytics/code-review. For review volume by day, look at PRs reviewed by Code Review; for this month's spend, Code Review cost; for comments that developers acted on, Code Review feedback; for severity trends, Code Review findings; and for a comparison between repositories, Repository breakdown. Together these five sections make up the Code Review analytics dashboard for an organization.